Claude Models on Google Cloud (Anthropic managed) and Claude Models on Google Cloud (Google managed) both support the Messages API, the Claude interface suited to custom agent loops and fine-grained control. Each version has the status Available, covering all models. The two count as separate platforms among the seven that support the API, yet the managing party makes no difference to the support stated for either one.